Firecrawl, a web scraping, crawling and search plugin for Claude Code, can return its results in five forms. These are markdown, HTML, screenshots, links, and structured data. In the last case the structured data matches a custom schema. The plugin's marketplace listing describes its markdown as clean and LLM-ready.